# Onboarding note: planning a first desktop agent

Welcome to the project. Before writing code, try the reference implementation, `computer-use-demo`, in the `anthropics/claude-quickstarts` repository on GitHub. It has every component Claude needs to operate a computer and exists to get people started. We are building our own environment on the Claude API with `computer_toolset_20260801`, which means delivering four things:

1. A virtual machine or container suitable for computer use.
2. Implementations of the tool's actions.
3. An agent loop that talks to the Claude API and executes `tool_use` results with those implementations.
4. An API or UI through which a user's input starts the loop.

Item 2 affects the request. The toolset consists of 17 member tools, and `enabled` is `true` for all of them by default, `zoom` included. Our first milestone has no zoom handler, so we withhold that member instead of returning errors when Claude calls it:

```json
{
  "type": "computer_toolset_20260801",
  "configs": {
    "zoom": { "enabled": false }
  },
  "cache_control": { "type": "ephemeral" }
}
```

`configs` maps member names to their settings. Only `zoom` is listed, so the other 16 members keep their defaults. Besides `enabled`, a member accepts `defer_loading`, which is used with tool search and is `false` unless set. The `cache_control` line adds a prompt caching breakpoint at the toolset definition.

A later milestone gives the agent a shell and file editing. No separate request is needed for that: the bash tool and the text editor tool are listed in the `tools` array next to the entry above, and custom tool definitions are added the same way. Note that the computer use tool isn't currently available in Claude Managed Agents.